Delete Connector Request Block, in the Claude API's beta Connectors API, can be called with curl:

```bash
curl https://api.anthropic.com/v1/organizations/connector_request_blocks/$DIRECTORY_CONNECTOR_ID \
    -X DELETE \
    -H 'anthropic-version: 2026-10-21' \
    -H 'anthropic-beta: ce-connectors-2026-09-16' \
    -H "Authorization: Bearer $ANTHROPIC_API_KEY"
```

`$DIRECTORY_CONNECTOR_ID` is the `mcpd_`-prefixed ID of the connector's directory listing, and `$ANTHROPIC_API_KEY` must be an Admin API key with the `write:connector_requests` scope. The request removes the organization's block for that connector. It works for Claude Enterprise organizations only, and not where HIPAA readiness is enabled.